# Code review: type checks on HTTP objects returned by `anthropic` Python SDK 1.x

A library that wraps the Claude API bumped its dependency to `anthropic` 1.x, which replaced `httpx` with the fork `httpx2`. This helper was left unchanged:

```python
import httpx

def response_url(error):  # error is an APIStatusError
    if isinstance(error.response, httpx.Response):
        return error.response.url

def log_request(request: httpx.Request): ...  # http_client event hook
```

**Comment 1: the `isinstance` check.** `APIStatusError.response` is an `httpx2` object in 1.x, so a test against the old `httpx.Response` class has to become `httpx2.Response`. The attribute access on the next line can stay, because the new types carry identical attributes.

**Comment 2: the hook annotation.** The `request` and `response` arguments given to `http_client` event hooks are `httpx2` types as well. So are `APIConnectionError.request` and the `.http_response`, `.headers` and `.url` values on raw and streaming responses.

```python
import httpx2

def response_url(error):
    if isinstance(error.response, httpx2.Response):
        return error.response.url

def log_request(request: httpx2.Request): ...
```

**Comment 3: how far to search.** For objects the SDK returns, edits are limited to `isinstance` checks and annotations that name `httpx.Response`, `httpx.Request`, `httpx.Headers` or `httpx.URL`. Also look for `cast_to=httpx.Response` on the low-level `client.get/post/...` methods, where the type is now `httpx2.Response`.

**Comment 4: removed names.** Elsewhere the package imports `anthropic.Transport` and `anthropic.ProxiesTypes`, and 1.x no longer exports either. `AsyncTransport` and `ProxiesDict` have likewise left `anthropic._types`. Use `httpx2.BaseTransport`, `httpx2.AsyncBaseTransport`, and `httpx2.Proxy` or a proxy URL string.